Watching her terminal, a mobile developer sees her assistant hand part of a task to a separate worker that she never requested. She wants to know whether this is normal and whether she has any say in it.

This is expected in Claude Code. Anthropic's guide says Claude Code often spawns subagents on its own to handle assigned tasks. A subagent is an isolated Claude instance with its own context window that returns only its result. She also has two ways to take control. She can direct subagent use explicitly, for example by typing "Have a separate agent review this code for security issues". She can also define reusable specialists, called custom subagents, as markdown files in `.claude/agents/` or `~/.claude/agents/`, and Claude then delegates to one automatically whenever a task matches its description.